**Q: I came back to an older project that uses beta user profiles in the Anthropic Python SDK, and `relationship` has vanished. What replaced it, and what else moved around that time?**

`access_type` replaced it. Version 1.3.0 (2026-09-01) removed `relationship` from beta user profiles in favor of `access_type`, and added `external_user_onboarded_at`.

Two more releases that month extended user profiles. Version 1.5.0 (2026-09-10) added the `user-profiles-2026-09-04` beta value and the `external_user_details` field. Version 1.6.0 (2026-09-15) added a `workspace_id` parameter to the user profiles methods.